**Q: I got through Sentry's OAuth consent screen without errors while setting up the Sentry triage quickstart for Claude Managed Agents. So my SSO-enforced org is fine, right?**

A successful consent doesn't prove that. The quickstart's README, in `managed-agents/sentry` of anthropics/claude-quickstarts, reports that testing against Sentry's own organization showed HTTP 403 on all calls after a successful consent. The authorization finished, and the resulting user-bound token was still rejected.

Your organization may respond differently, because the exact response depends on its configuration. For that reason the README advises treating any SSO-enforced or policy-restricted org as potentially affected until a manual run proves otherwise. The quickstart's manual trigger is:

```bash
uv run python run_now.py
```